Partway through a job, a second data file arrives that the agent should also see, and the Managed Agents session is already open. The file can join the existing session as an extra resource. After uploading it, Java code names it by file ID in a `BetaManagedAgentsFileResourceParams`, nests that inside `ResourceAddParams` (package `com.anthropic.models.beta.sessions.resources`), and sends it with the Anthropic SDK's beta method `client.beta().sessions().resources().add(...)`.

```java
var addParams = ResourceAddParams.builder()
    .betaManagedAgentsFileResourceParams(BetaManagedAgentsFileResourceParams.builder()
        .fileId(file.id())
        .build())
    .build();

var resource = client.beta().sessions().resources().add(session.id(), addParams);
```